An editor at a museum is preparing an exhibition with wall labels, an audio guide script, and a catalogue essay. All of it must follow the same house rules: British spelling, short sentences, dates written a particular way. She wonders whether she has to repeat those rules each time Claude starts on another piece.

In the new Claude Projects, announced in beta for Team and Enterprise plans on November 30, 2026, she does not. Claude splits related work into threads that run in parallel, and a project's instructions are set once. Every thread in that project starts with them. She writes the house rules into the project's instructions a single time, then sends the exhibition work, and the thread for the labels begins with the same instructions as the thread for the essay.